An audit report for a supermarket chain lists how Claude behaves in each store's Slack channel. Wherever the setting comes back empty, the report's author prints "Respond automatically", and a few store managers say that's wrong.

The report reads `reply_mode` from the Claude Tag API (beta, Claude Enterprise organizations only). A channel that stores no reply mode holds `null` there. In a read with `include_inherited` set to `true`, which returns the values that apply, its source is `{"type": "default"}`.

That `null` means `automatic` only when two things are both true: no person chose a mode in Slack that isn't stored, and no person attached the channel to an on-call setup before Claude's first use. An unstored choice still applies, and an on-call channel can start at `always_awake`. The report should print "none stored" for `null` instead of naming a mode.